**I'm fairly new to this. We use Claude Models on Google Cloud (Google managed), so what should I know before asking for EFS?**

Start with your Anthropic account team, because that is how you get Enterprise Frontier Safeguards (EFS), the beta Zero Data Retention (ZDR) offering, on Claude Models on Google Cloud (Google managed). If you have a Business Associate Agreement (BAA) with Anthropic, EFS is not currently available on that platform.

Claude Opus 5.6 needs extra care there. EFS might not write its data to your bucket, and eligible customers can qualify for ZDR on this model without a bucket. Having a bucket doesn't settle the matter either: ask your Anthropic account team to confirm ZDR for Claude Opus 5.6 before you rely on it.